Thinking against a token budget is called extended thinking in the Claude Messages API, and it is deprecated. A request gets it by supplying `budget_tokens`, which is mandatory for this mode, with `thinking.type` set to `"enabled"`; it may add `display` or the beta field `block_binding` (beta `thinking-binding-controls-2026-08-01`). If the chosen model takes `"adaptive"` as well, as Claude Mythos Preview does, adaptive thinking is the recommended choice over the budget:

```json
{"thinking": {"type": "adaptive"}}
```